**How to archive an environment by its ID in the Claude API**

When you know an environment's ID and want to archive it, send an HTTP POST to that environment's path with `/archive` appended. For the ID `env_011CZkZ9X2dpNyB7HsEFoRfW`, the request line is:

```
POST /v1/environments/env_011CZkZ9X2dpNyB7HsEFoRfW/archive
```

This operation is named Archive Environment and belongs to the beta part of the Claude API. Its general form is `/v1/environments/{environment_id}/archive`, and its method is POST. Keep in mind that new sessions cannot be created with an archived environment.